**The Claude for Government setup wizard**

The setup wizard is where administrators begin configuring the Claude for Government admin portal after their agency moves from Claude for Government Web to Claude Desktop. The work falls to the agency's administrators because nothing administrative is copied from the web app: neither roles nor administrative settings carry over. Administrators set up the admin portal themselves, and the wizard is the first step.